**I'm new to analysis and have been trying Anthropic's data plugin. If a pattern shows up clearly when I compare whole groups, I assume Claude is meant to treat it as true of each member of those groups. Is that right?**

No. The statistical-analysis skill in the data plugin of anthropics/knowledge-work-plugins tells Claude to be careful about applying group-level findings to individual cases. The reason is that aggregate trends, meaning patterns measured across groups taken as wholes, may not hold for individuals. The skill calls this error the ecological fallacy. A result of the form "Countries with higher X have higher Y" is a finding about countries, and it does not show that individual people with higher X have higher Y.